A designer at a meal delivery service watches people test her restaurant picker in Claude on their phones. Most assume there is only one restaurant, because a single card fills the width exactly. Those holding the phone in one hand stretch to reach the Order button at the top.

The picker is an inline carousel in an MCP App, a row of side-by-side items within an interactive interface in the Claude conversation. On mobile, carousel cards are optimized for horizontal swipe, and Anthropic's design guidelines address both of her problems. Letting the next card peek into view signals that the row scrolls, so she should size cards to leave part of the following one visible. Keeping primary actions in the lower portion of each card puts them within thumb reach, so the Order button moves down.